**Q: I'm writing a thin Java wrapper over the Managed Agents credential methods. Can both helpers just forward `vaultId` as the first argument?**

Only the create helper can. In the Java SDK's beta API for Claude Managed Agents, a vault stores MCP server credentials, and the two calls put its ID in different places. `credentials().create` receives the vault ID as the first positional argument. `credentials().update` uses that position for the credential ID and reads the vault ID from `CredentialUpdateParams.builder().vaultId(...)`.

```java
// create: vault ID is positional
var credential = client.beta().vaults().credentials().create(vault.id(), createParams);

// update: credential ID is positional, vault ID is in the params
client.beta().vaults().credentials().update(credential.id(),
    CredentialUpdateParams.builder()
        .vaultId(vault.id())
        .auth(updatedAuth)
        .build());
```

`createParams` is a `CredentialCreateParams`, and `updatedAuth` is a `BetaManagedAgentsMcpOAuthUpdateParams`. Give your update helper both IDs.